A developer at a logistics firm has an interface that shows shipment data inside Claude. It always displays the same default warehouse, uses the company's own look, breaks on phones, and requires a gesture nobody guesses. He wants a checklist for what to fix.

Anthropic's design guidelines for MCP Apps, the interactive interfaces shown in Claude conversations, give four principles that match his four problems:

- **Conversational**: fit naturally into dialogue and don't make users learn new interaction patterns, so the odd gesture goes.
- **Contextual**: let the arguments Claude passes to the tool inform what appears and when, so the warehouse shown is the one requested.
- **Integrated**: inherit styling and conventions from the containing environment.
- **Adaptive**: cope gracefully with variable sizing, mobile viewports and diverse accessibility needs.